**Q: When I open a Claude Code on the web session in VS Code, the extension always switches to the session's branch for me, doesn't it?**

Not always. Since Claude Code 2.1.323, it depends on the folder. If you open a Claude Code on the web session in a folder where Claude Code's sandbox is on, the VS Code extension no longer switches to the session's branch for you, and the dialog says why. The change is tied to that condition, the sandbox being on in the folder. In that case, don't assume you're on the session's branch after opening it.